Halfway through a large rename across a web project, Jonas has switched his Claude Code session to `acceptEdits` mode. A meeting is about to start. He wants the work to continue without his terminal, and he worries that detaching will reset the mode he chose.

Backgrounding the session preserves it. Typing `/bg` or pressing `←` turns the conversation into a background session, which keeps running with no terminal attached and shows up as a row in agent view, the research preview opened with `claude agents`. Claude Code keeps the permission mode the session was in at that moment, so a session switched to `acceptEdits` or `auto` stays in that mode after detaching.

```text
/bg
```

Since the mode carries over unchanged, Jonas should confirm before leaving that it is the one he wants the unwatched session to use.